A peer tutor at a law school wants to tell her study group what to expect from a practice session before they try one. The cold-call-prep skill, part of the Law Student plugin in anthropics/claude-for-legal, prepares students for unannounced questioning in class and follows a fixed order. After loading the student's classes, professors and learning style, it identifies the reading. It then predicts 6-10 likely questions, weighted to the professor's known tendencies. Next comes a Socratic drill, in which Claude is told to ask, wait, push back and narrow the question when the student is stuck, without giving answers. The session closes with a post-drill summary that sorts the questions into strong, shaky and missed, and states what to re-check before class.